MCP-UI's custom message protocol defined its own message types, among them tool, intent and prompt, for communication between a UI and its host application. SEP-1865, the proposal created on 2025-11-21 that introduced MCP Apps to the Model Context Protocol (MCP), considered this protocol as an alternative and chose MCP's JSON-RPC instead. The proposal noted that MCP-UI's message types can be translated to a subset of the JSON-RPC messages it proposes. Because SEP-1865 is Final, it shows the design as accepted and omits later protocol changes.